Building a formal approver chain for each type of letter requires knowing who signs off inside an organization with a hierarchy. For in-house teams, that means learning their approval matrix, the identity of the general counsel (GC), and the point at which something is sent to the business or to outside counsel. For midsize and large firms, it means partner sign-off thresholds and the person who approves assertion letters. These approval-chain questions are asked by the `cold-start-interview` skill of the ip-legal plugin in Anthropic's claude-for-legal repository.